The acl tag of the Zoom Calendar API handles a calendar's ACL (access control list) rules with five operations, as inventoried by the partner-built Zoom plugin in anthropics/knowledge-work-plugins. `Listacl` lists a calendar's rules and `Insertacl` creates a new one, both on the collection path. `Getacl`, `Patchacl` and `Deleteacl` read, update and delete a single rule identified by `{aclId}`.

```
GET    /calendars/{calId}/acl           Listacl
POST   /calendars/{calId}/acl           Insertacl
GET    /calendars/{calId}/acl/{aclId}   Getacl
PATCH  /calendars/{calId}/acl/{aclId}   Patchacl
DELETE /calendars/{calId}/acl/{aclId}   Deleteacl
```